A Claude Code plugin that wants its commands and agents to call an external server's tools first has to configure that Model Context Protocol (MCP) server. After configuration, those tools can be used the same way as Claude Code's built-in ones, according to the plugin-dev toolkit's mcp-integration skill (file `references/tool-usage.md` in anthropics/claude-plugins-official). Each one is addressed by a name that joins the plugin, the server and the tool:

```
mcp__plugin_<plugin-name>_<server-name>__<tool-name>
```